A troubleshooting bot for hobby 3D printers saves the identifier from its first Claude response in a column called `conversation_key` and reuses it for every later question. The second turn works and the third doesn't.

The bot uses message threads, the beta Messages API feature (header `message-threads-2026-08-12`) that keeps a conversation on the server. A create request stores the conversation, with Claude's reply included, under that response's `id`. The `id` is not a permanent handle, though: each one can be continued only once, and a thread is append-only, so the next turn always builds on the latest response.

The fix is to overwrite the saved value after every response. Turn two passes the `id` from turn one, and turn three passes the `id` from turn two:

```json
"thread": {"type": "continue", "previous_message_id": "<id of the latest response>"}
```